Deciding which binders to drop or redesign at every round of a campaign rests on two groups of checks when time is limited. The current top N designs get re-prediction and pose agreement (A1), monomer refold (A2) and the function/epitope test (A5). The shortlist gets checks that finish in minutes: chemical liabilities (B1), charge (B2), hydrophobic surface (B3), aggregation-prone stretches (B4), designability (B7), format and manufacturability (B8) and self-association (A8). This per-round routine comes from the time-short order of work in the binder-gauntlet skill, found in the anthropics/life-sciences repository.